A product manager at a security consultancy wants to sell a service in which analysts use Claude and hand clients finished reports. He has an ordinary user login and wonders whether he can file the paperwork himself.

He can't. Serving customers falls under external use of Anthropic's Cyber Verification Program (CVP), and the applicant must be an Owner or Primary Owner of a Claude account, or an Admin of a Claude Console account. That account must already be approved for CVP.

Two kinds of offering accept applications. In a managed service, staff operate Claude and the customer receives only reviewed deliverables. In a constrained product, customers use a defensive tool but can't direct the model or see its raw output; this type is open for Defense Access with data retention on. Unconstrained products, such as ones where customers prompt the model, can't be applied for yet.